**Q: Need a gap-free resume for a Claude Managed Agents session in TypeScript. Stream first or history first?**

Open the stream first, and read history before consuming it. Once open, the stream buffers server-side while you page through the full history. A set of seen event IDs filters out the overlap.

```ts
const seenEventIds = new Set<string>()
const stream = await client.beta.sessions.events.stream(session.id)

for await (const event of client.beta.sessions.events.list(session.id)) {
  if (!event.processed_at) continue // still queued
  seenEventIds.add(event.id)
  handle(event)
}

for await (const event of stream) {
  if (!('id' in event)) continue // live previews have no id
  if (!seenEventIds.has(event.id)) {
    seenEventIds.add(event.id)
    handle(event)
  }
  if (event.type === 'session.status_terminated') break
  if (event.type === 'session.status_idle' && event.stop_reason.type !== 'requires_action') break
}
```

This procedure is needed because the stream uses SSE, which has no replay, so a plain reopen silently misses events emitted while you were disconnected. `handle()` is your own function.